**Keeping every earlier byte identical while giving Claude a new instruction**

Byte-for-byte equality is the price of a prompt cache hit on the Claude Messages API: everything up to the cache breakpoint must match a recent request exactly. An instruction that arrives late must therefore go where it disturbs nothing already sent, and the tail of the message history is that place. Text added there leaves `tools`, `system` and all prior turns untouched, so only the addition counts as fresh input. The feature that puts an operator instruction in that spot is the mid-conversation system message, a `role: "system"` entry in `messages`, available on models including `claude-sonnet-5-6` and `claude-opus-5-5`.